Building an internal dashboard for a university's IT office, a developer wants a table showing each website rule set for Claude, when it last changed, and which rows are read-only. The Claude Tag API (beta, Claude Enterprise organizations only) returns this with each domain entry, the allow or block rule stored in a Bundle.

A response entry repeats `match` and `action` from the request and adds several fields. `type` is always `bundle_domain`. The `id` begins with `apr_`, and `bundle_id` identifies the Bundle, which suits a grouping column. The Boolean `read_only` is `true` for a read-only entry, so the dashboard can mark those rows. `created_at` and `updated_at` are RFC 3339 timestamps for when the entry was added and when it last changed. The developer can fill the table from `GET /domains`.